Two sister companies run a car-wash booking service and a parking-payment app. Each has its own Anthropic organization, and the two organizations are linked together in Anthropic's Verification Portal, where organizations request Anthropic's programs. The booking team has proved ownership of six Google Cloud projects and the parking team four. A developer on the parking side assumes there is room for six more.

There is no room left. These proven projects are linked cloud accounts, and the default limit is 10 on each cloud. Organizations that are linked together in the portal share one limit, so six plus four uses up all 10 for Google Cloud. Beyond that point, the portal says "Account limit reached". The count is kept for each cloud, so the Google Cloud projects don't reduce the 10 available for AWS accounts or the 10 for Azure subscriptions.